An engineer tuning a Claude-powered SQL tutor keeps a spreadsheet of failing eval cases with improvised labels such as "weird" and "flaky". The labels do not tell anyone what to fix.

The hill-climbing guide in the `claude-api` skill offers a fixed set of five root-cause buckets for failures that remain when an improve-and-rerun loop stalls:

- **Artifact gap:** the model never had the fact it needed.
- **Grader disagreement:** the output looks correct but is marked wrong, or prompt and rubric ask for different things.
- **Harness / infra:** the case broke before a scorable output existed.
- **Structural:** the content exists in the artifact, but the model did not reach it.
- **Variance:** results flip between runs of identical code.

The artifact is whatever is being tuned, such as the tutor's prompt. Each bucket calls for a different response, and only artifact gaps are answered by another content round.